"5. Open questions" is the part of the bootstrap threat model, in the Claude Cookbook vulnerability detection agent recipe (April 22, 2026; Python Claude Agent SDK, `claude-opus-4-7`), that lists what source code alone cannot answer. The items serve as the agenda for the later owner interview. In the sample run on `canary.c`, one asked who supplies `argv[1]`, since that decides whether the memory bugs are local-only footguns or remote code-execution primitives. Another asked what uid, capabilities or container the binary runs as, which sets the blast radius of a successful exploit.